The capacity planner at a grocery-delivery company needs a worst-case figure. A catalog-cleanup job and a live substitution chat use the same model on the Claude API, from different workspaces, and she must say what the chat can count on while cleanup runs flat out.

A workspace rate limit makes that calculable. Suppose the organization's limit for the model is 2,000,000 input tokens per minute and the cleanup workspace is limited to 1,500,000. The other workspaces are left 500,000 of the organization's limit, plus anything that the cleanup workspace doesn't use.

- At the full 1,500,000, cleanup leaves 500,000.
- At 1,000,000, it leaves 1,000,000.
- At 0, it leaves the whole 2,000,000.

So 500,000 is the planner's low figure, shared by all the other workspaces, and the cap doesn't set aside idle capacity. Per-workspace rate limit configuration isn't available on Claude Platform on AWS.